Henrik's company is retiring its invoicing product, and the plugin built for it is still live in Anthropic's directory, where people can add it from claude.ai. He wants new users to stop finding it.

Removing a live plugin is called delisting, and it's done in the developer portal. Henrik opens the plugin from **Submissions** at claude.ai/directory/manage, opens the menu in the page header, and selects **Delist plugin**.

That action asks the directory to stop listing the plugin, and the change can take time to reach every Claude app. If a colleague still sees the plugin soon afterward, that delay may be the reason. The menu shows **Delist requested** while the request is pending. People who already installed the plugin stop getting updates, and their copy may be removed, so Henrik should plan for existing users too.